**Q: We're planning our roadmap. Is a chat-based commerce agent a dead end once voice and third-party shopping bots arrive?**

The authors of Anthropic's "A guide to the anatomy of effective commerce agents" (September 2, 2026) forecast that the architecture will outlast the chat panel. The same agent can work over voice, and it can act proactively on a fare drop before the user asks. For a team that already has the evals and the tools, they call those presentation-layer projects. Further out, they expect some storefront traffic to come from agents that shop on behalf of users. They say the same provenance, staging, and approval rules that keep a business's own agent in bounds will let it open its tools to those agents safely.